`anthropic-version` and `anthropic-beta` are the two optional headers accepted by Delete Session (Amazon Bedrock), the Claude API beta endpoint that permanently deletes a Managed Agents session. Their types differ: `anthropic-version` is a string, while `anthropic-beta` is an array of `AnthropicBeta` values. As curl options they can look like this:

```bash
-H 'anthropic-version: 2026-10-21' \
-H 'anthropic-beta: managed-agents-2026-04-01'
```